# Design note: storing the result of a Claude Tag credential update

Our admin tool edits Claude Tag Bundle credentials, the secrets that a Bundle holds for outside services, through the Claude API's beta Update Bundle Credential endpoint. This note records how the tool treats a successful reply.

**Take the record from the response.** Success is HTTP 200, and the body is the credential object. The tool stores all of its fields: `id`, `bundle_id`, `type`, `display_name`, `auth`, `allowed_hosts`, `path_prefixes`, `read_only`, `created_at`, `updated_at` and `last_used_at`.

**Keep scope as two lists.** Where a credential is sent is described by a pair of arrays, for example:

```json
{
  "allowed_hosts": ["api.example.com"],
  "path_prefixes": ["/api/v1/"]
}
```

An update request takes each one as the whole list, so the edit form starts from the stored array. A request accepts 1 to 100 hosts, each a hostname or `*.` followed by a domain. It accepts up to 8 path prefixes of up to 128 bytes, each starting with `/`.

**Parse times as UTC and allow for null.** The values of `created_at` and `updated_at` are strings in the form `"2026-12-09T18:00:00Z"`. Since `last_used_at` may come back as `null`, its column is nullable and the parser checks it first.

**Let `read_only` control the edit button.** This boolean is `false` in Anthropic's example response. For a credential where it is true, the tool hides the form and tells the administrator to make the change in claude.ai.